`https://www.googleapis.com/auth/cloud-platform` is the Google API scope that a Claude Tag connector built on a GCP service-account key requests when the admin specifies none. To request something else, such as `https://www.googleapis.com/auth/drive.readonly`, the admin types the scopes into the connect form while adding the connector through **Custom connector**. The place for them is the optional **Scopes** field, which exists on the service-account route but not on the Google sign-in route.